`custom_connection`, or credentials entered at connection time, is an authentication type for Claude connectors that asks each customer which OAuth client Claude should use. Claude doesn't register a client itself, and Anthropic doesn't hold one. Every customer must be able to create an OAuth client in the developer's product, which usually means an administrator sets up the connector for their organization. Where customers lack that ability, use a Client ID Metadata Document (CIMD) or Dynamic Client Registration (DCR) instead.